**Q: Say a furious customer has ordered from my shop a dozen times and wants a refund that's past our window. Wouldn't the ticket-deflector skill just bend the rule to keep her happy?**

It is told not to. The refund-denial example for ticket-deflector, part of Anthropic's Small Business plugin, instructs Claude not to draft a refund merely because the customer is loyal and her email is angry. Its made-up customer has eleven prior orders, and the example puts it this way: "Eleven orders is a reason to handle her carefully, not a reason to invent an exception the owner never wrote." An exception remains possible, but it belongs to the business owner, who decides after reading the draft reply.